A Windows administrator wants Claude to post shift updates to Teams channels without a confirmation. She added the permission to a user-level registry policy, and nothing changed.

In Claude Desktop 18.57950.1 or later, an `allow` for a send tool of the local Microsoft 365 connector must name the tool exactly in the entry's `toolPolicy`:

```json
{
  "toolPolicy": {
    "teams_send_channel_message": "allow"
  }
}
```

It counts only if it comes from device management, from a bootstrap server that device management names, or from the Enterprise Admin Console. On Windows, device management means machine policy under `HKLM`, not user policy under `HKCU`, so she must move it.

Once it counts, Claude calls the tool in the Claude tab without asking the user. In Code, the calls follow the user's permission mode and approvals, as for a tool with no `toolPolicy` entry.